The developer of a travel-itinerary backend in Go needs a request to the Claude API to contain a literal JSON `null` for a field. Leaving the field unset only drops the key, so he has been patching the marshaled bytes by hand.

Two helpers in the Anthropic Go SDK's `param` package replace that patch. For a field of type `param.Opt[T]`, the type of most optional primitives, he assigns `param.Null[T]()`. For a field that holds a struct `T`, he assigns `param.NullStruct[T]()`. To test the result, `param.IsNull` returns true in both cases. In this illustration, `p.Name` is an optional string and `p.Point` is a struct:

```go
p.Name = param.Null[string]()       // 'null' instead of string
p.Point = param.NullStruct[Point]() // 'null' instead of struct

param.IsNull(p.Name)  // true
param.IsNull(p.Point) // true
```

The package is imported from `github.com/anthropics/anthropic-sdk-go/v2/packages/param`.